To save money, the developer of a code-migration agent wrote a helper that deletes old file contents from the conversation before each Claude API call. Requests got shorter, but cache reads fell off.

Every edit to the context breaks the prompt cache from the point of the edit onward. That holds for server-side context editing and compaction as well as for a home-made trim. A helper that edits before each call triggers the break each time.

Client-side edits carry a second consequence. On models that run the preserved-thinking check, changing earlier turns from the client also invalidates the thinking that came later in the conversation. The developer should confine any client-side prune to natural boundaries, gate it on whether the model runs that check, and consider the server-side options for a long loop.